A backend developer has just been added to a team channel where Claude takes requests. Before asking for a code change, he wants to know whose name will appear on the pull request, and whether his teammates could reach his own files by asking Claude.

Where Claude Tag is active in a channel, Claude doesn't act on behalf of a single user. It has its own account in each system it touches. It posts in Slack as the Claude app, opens pull requests as the Claude GitHub App, and queries a data warehouse under a service account provisioned by an admin. The pull request would therefore come from the Claude GitHub App.

On his second question, Anthropic says that because no personal user credentials are in play, a shared channel can never become a side door into someone's private documents.